A plant-care reminder app wraps each Claude call in a hand-written Rust loop. On failure, the loop searches the error's text for words like "limit" or "timed out" to decide what to tell the user and whether to try again.

Both halves of that loop overlap with what the Claude API Rust SDK (in beta) provides. The SDK retries failed requests itself. For the errors that it returns, code should branch on the variant of the `CallError` enum and on the API error's `kind()`, never on the message text.

```rust
use anthropic::{ApiErrorKind, CallError};

match client.messages().create(params).await {
    Ok(message) => println!("{}", message.text()),
    Err(CallError::Api(error)) if error.kind() == ApiErrorKind::RateLimit => {
        eprintln!("Rate limited: {error}");
    }
    Err(CallError::Timeout(error)) => eprintln!("Timed out: {error}"),
    Err(error) => return Err(error.into()),
}
```

The message can still be printed for the logs, as above; it just shouldn't drive the decision.